**When the Claude API answers `plugin_name_taken`, can I count on it telling me which plugin has the name?**

Not always. The `plugin_name_taken` error, HTTP status 409, means that the marketplace already holds the name in question. Its `details` object, `PluginNameTakenErrorDetails`, has a `plugin_id` field identifying the Plugin that holds the name, but that field can be absent. It is typed as an optional string or null:

```
error_code: "plugin_name_taken"
plugin_id: optional string or null
```

Write your handler so that it copes with a missing or null `plugin_id`. Check `error_code` as well as the status, because the Plugins resource also uses 409 for `scan_pending`.